Yesterday Leila, an event planner, spoke a seating request to Claude in desktop Excel. Today she wishes she could replay the recording to hear her exact phrasing. No recording exists to play back. Leila used dictation, the Claude for M365 feature that accepts spoken prompts in Excel, PowerPoint, Word, and Outlook. Dictation streams audio to Anthropic, where it is transcribed, and the audio is not retained after transcription. The only thing that remains is the resulting text in the composer, the box where the prompt is written. If Leila wants to check her wording next time, she can click the microphone icon again to stop listening and read the text before sending. The feature requires a desktop application and an organization that uses direct Claude authentication.